Conflating "no answer" with "negative" is an eval flaw in which a case that yielded no answer is treated as if the system had given a negative one. In an audit of an eval (the test cases and grader used to compare models or prompts on the Claude Platform), this counts as high severity, since it is likely to make the numbers actively misleading. The audit report therefore raises it early, before lesser findings that add noise or limit generality without changing the conclusion.